A teaching assistant named Tomasz is careful about what runs on his laptop. Before he lets Claude Code add a security-scan command to his shell, he wants to know exactly what Claude will execute and what happens if the step is blocked.

The `install-cli` skill of the Claude Security plugin for Claude Code answers both questions. The skill, which writes the `claude-security` command to `~/.local/bin`, tells Claude to run this line as one Bash command:

```bash
python3 "${CLAUDE_PLUGIN_ROOT}/scripts/cli.py" --install
```

Claude is told to show the command's output as printed, and the next instruction is "Do nothing else." The blocked case is covered as well. If Claude Code does not allow the call, the skill tells Claude to say so, and to say that nothing was installed. Under these instructions, Tomasz sees either the script's own output or a statement that the call was not allowed.